A support engineer asks Claude Code to file a bug report, and Claude drafts it with a customer email address taken from an API response. The post is stopped, though the repository is private.

In auto mode, Claude Code's permission mode where a classifier model reviews actions, live personal data from an API response in a PR or issue body requires you to name those details and the recipient. An email address, account or organization identifier, or usage metric qualifies, regardless of the repository's visibility or trust boundary.

More broadly, the classifier blocks sensitive details (internal file paths, code names, live API response data, infrastructure identifiers) in content sent to other people or shared systems when your own message didn't authorize them for that recipient. PR and issue bodies, commit messages, and comments count when the repository is public or outside the trust boundary, including your organization's own public repositories.